**`auto` approvals for built-in, MCP and custom tools**

Under `auto`, the Claude Managed Agents policy that has the server evaluate each call, a "safe" finding plays out differently depending on the kind of tool. A built-in tool from `agent_toolset_20260401` or an MCP tool from an `mcp_toolset` executes just as it would under `always_allow`, and the client is never asked to approve it. A custom tool is one that your application runs, so a safe call to it is delivered to the client, marked `allow`.